# Starting, Stopping and Giving Up: Timing Rules for Claude Managed Agents Clients

A Python program that follows a Claude Managed Agents session has to decide when to begin listening, when a turn is over and when to abandon a wait.

**Beginning.** In the basic streaming loop with custom tools (tools the client runs itself), the stream is opened before the prompt is sent, and iteration comes third.

**Ending.** An idle session is not always a finished one. The stop reason `requires_action` shows that the session is waiting on the client, so the exit case carries a guard that lets such events pass.

```python
with client.beta.sessions.events.stream(session.id) as stream:
    client.beta.sessions.events.send(session.id, events=[
        {"type": "user.message", "content": [{"type": "text", "text": "Check the build."}]},
    ])
    for event in stream:
        match event.type:
            case "agent.custom_tool_use":
                ...  # branch on event.evaluated_permission
            case "session.status_idle" if event.stop_reason.type != "requires_action":
                break
```

Without the guard, the loop would leave while the session still needed an answer. A stream can also fail, or end with no error before the turn is over. This loop does not reconnect, and a client has to do so until it reads the status that ends the turn.

**Giving up.** A client that polls has a different hazard. The SDK is preferred here, but some developers write the poll loop on raw HTTP libraries and trust `httpx.Timeout(120)` or the `requests` argument `timeout=(5, 60)`. Neither limits the duration of a call. Both read timeouts apply to each chunk and restart with every byte, which lets a slowly dribbling response hold the call open indefinitely.

A total limit takes one of two forms. The loop can track `time.monotonic()` and exit once a deadline has passed, or the work can be wrapped:

```python
await asyncio.wait_for(poll_events(), timeout=120)  # poll_events is your coroutine
```